An employment attorney at a retail chain has just received a drafted board summary and is weighing what comes next. One witness account is still unresolved, and the general counsel may need to hear about it.

The internal-investigation skill in the employment-legal plugin of Anthropic's claude-for-legal repository tells Claude to end with a next-steps decision tree, a set of options for what to do now, following `## Outputs` in the plugin's CLAUDE.md. There are five default branches: draft the X, escalate, get more facts, watch and wait, and something else.

The skill calls these defaults "a starting point, not a lock-in" and tells Claude to customize the options to what it just produced, here a board summary. The choice among them belongs to the attorney. As the skill puts it: "The tree is the output; the lawyer picks."